**Archiving a worktree session in Claude Desktop: ignored files**

Archiving a session in the Code tab of Claude Desktop moves it to your archived sessions, and it can cost you work when the session has a worktree, an isolated Git copy of the project. Files that Git ignores, `.env` for example, are not counted as changes, so their presence doesn't stop Desktop from deleting the worktree. Copy any ignored file you still need to a folder outside the worktree before the session is archived.